**The Auto-memory switch in `/memory`**

The Auto-memory switch sits in Claude Code's `/memory` command. Version 2.1.359, released January 5, 2027, improved it in two ways. The switch began stating which projects it covers, and turning it off started working in a project that has its own setting. Use `claude --version` to check which Claude Code version you have installed.